**Q: Claude built our volunteer documents and they look good. What's worth asking for next, and do I need to start over?**

Continue the same conversation. Claude Academy's volunteer management use case suggests three kinds of follow-up prompt. One adds role descriptions for new positions, such as a Curriculum Developer or a Family Engagement Coordinator, with the instruction "Use the same detailed format as the existing roles." Another asks for a program evaluation system: quarterly volunteer satisfaction surveys, an annual program impact assessment, a volunteer retention metrics tracker and a program improvement planning template. The third requests recruitment materials, including a one-page program overview flyer, social media post templates, a volunteer interest form and talking points for recruitment presentations.